Weeks of experiments have left Chiara with a long list of finished Claude Code jobs. She'd like to clear them out but hesitates, because one conversation contains an explanation of a database bug she may want to reread.

`claude rm <id>` removes a Claude Code background session from the list shown in agent view (research preview). It also removes a worktree, a separate working copy of the repository, that Claude created for the session, when that is safe to delete.

```bash
claude rm <id>
```

Her explanation is not lost: the conversation transcript stays on her local machine and remains available through `claude --resume`. Chiara should expect that the deletion won't always go through, since Claude Code can refuse to delete a session because of its worktree, for instance when it holds unpushed commits or couldn't be removed.